Suppose a requestor asks about an MCP task using an ID that is malformed or unknown to the receiver, the party that holds the tasks. Whether the method is `tasks/get`, `tasks/result` or `tasks/list`, SEP-1686 treats this as a protocol error. A `tasks/list` call carrying a cursor that is invalid or does not exist is handled identically. In all these cases the receiver MUST respond with JSON-RPC code `-32602`, Invalid params. The rule comes from the Model Context Protocol Tasks proposal created 2025-10-20, a historical record of the experimental tasks feature in the `2025-11-25` specification.